# Questions and answers: reading the charts in an S&P Global earnings preview

These answers describe the Chart.js helper functions in report-template.md, the HTML template of the earnings-preview-beta skill in S&P Global's partner-built plugin (anthropics/financial-services repository).

**What do green and red mean on the growth chart?**
`createRevGrowthChart` tests each year-over-year value with `v >= 0`. Flat or rising revenue gets a green bar and falling revenue a red one. The chart carries just the most recent 4 quarters, because it is given only quarters where the comparison can be computed.

**Do the colors work the same way on the price chart?**
The test is different. `createAnnotatedPriceChart` plots daily closes and takes each earnings date as `{ date, label, move }`, where `move` is a string. A string that starts with '-' produces a red dashed vertical line, and anything else produces a green one. Labels alternate between the 'start' and 'end' positions.

**Which axis belongs to which series on the revenue chart?**
In `createRevEpsChart`, the bars are revenue and read against the left y-axis. The line is diluted earnings per share and reads against the `y1` axis on the right.

**How is the subject company told apart from its peers?**
The `isSubject` flag controls this. `createCompPerfChart`, which rebases every ticker to 100 using its first price, draws the subject solid at width 3 and competitors dashed at width 1.5. `createPEChart` uses color, with navy for the subject and light blue for peers, on horizontal bars (`indexAxis: 'y'`) sorted in descending order of last-twelve-months P/E.